**I administer our Claude organization and I'm used to finding activity through the Compliance API and Cowork monitoring. Will Claude Duet chats show up there, including the screenshots Claude takes on people's Macs?**

They aren't in the Compliance API yet. That gap covers Claude Duet chats as a whole, including screenshots and text from files. In Claude Duet for Mac, Claude takes screenshots during computer use (the beta feature for seeing, clicking, and typing in allowed apps) and saves them with the conversation, so those images are part of what's missing from the API. Cowork monitoring isn't a substitute either: don't rely on it for a record of Claude Duet chats.